Zoom with Bonsai, and Atlassian's tools, are the subjects of two partner statements in Anthropic's announcement of new Claude for Small Business workflows and integrations. One says that "Zoom captures what was said and Bonsai turns it into the work, ready for the owner's OK." The other covers Jira, Confluence, Loom, and Trello, and says that Claude and the Atlassian connector plan the week, track the campaign, and turn tasks owners repeat into workflows they don't have to rebuild.